A developer using the SDK or the `ant` CLI doesn't write report URLs for the Usage and Cost Analytics API by hand, because three parameters produce the URL forms. A project tag filter, shaped in JSON as `{"claude_project": {"cost_code": ["CC-4410"]}}`, goes in `tags` (`--tags`). A list of project IDs goes in `claude_project_ids` (`--claude-project-id`; Java `claudeProjectIds`). A grouping such as `claude_project_id` or `tags.claude_project[cost_code]`, the text after `group_by[]=`, goes in `group_by` (`--group-by`; Java and PHP `groupBy`). Reporting by project and project tag is in beta under `analytics-usage-cost-2026-08-24`.